**An OAuth app that isn't ready to link customers yet**

Having an OAuth app on Claude Platform is not enough to start connecting customers and charging Claude API requests to their organizations. Check it for three items first. Does it have client authentication? Does it have an operator service account, the developer's own account that billed requests are sent as? Does it have a default workspace? An app with all three meets the setup requirement for Linked billing, which is currently in beta.